**Q: I'd love to see Claude digging through a real mailbox. Is there any Agent SDK sample that connects to email?**

Look at the Email Agent demo in Anthropic's `anthropics/claude-agent-sdk-demos` repository. It lives in the `email-agent` directory and is an email assistant that works over IMAP. It can display your inbox, perform agentic search to find emails, and provide AI-powered email assistance.

After cloning the repository, move into its folder and follow the setup instructions there:

```bash
cd email-agent
```

Two caveats apply. The Email Agent is still in development, and like every Claude Agent SDK demo in that repository it is meant for local development only, not for production deployment or use at scale.